**`structuredContent` becomes `unknown` in TypeScript**

`structuredContent`, the structured JSON field of a Model Context Protocol (MCP) tool result, has its TypeScript type widened from `{ [key: string]: unknown }` to `unknown` by SEP-2106, the Final proposal created 2026-01-06. The wire format is unchanged, but the widening is source-breaking for typed consumers, because TypeScript forbids property access on `unknown` without a narrowing guard. This line compiled before and no longer type-checks:

```typescript
const temp = result.structuredContent?.temperature;
```

The break is intentional, since the earlier type was wrong whenever a tool returned a non-object.